A lab manager at a university wants an AI agent to run shell commands on the group's own workstation, fenced in by rules she can edit, and she would like to be guided through the setup one step at a time.

The `openshell-sandbox` skill does this. It lives in `managed-agents/self-hosted-sandboxes/openshell/setup-skill.md` in the anthropics/claude-quickstarts repository. It is a step-by-step walkthrough for setting up NVIDIA OpenShell, an open source runtime for agents, as the self-hosted sandbox for Claude Managed Agents. The walkthrough covers the host check, installing OpenShell, creating the agent and environment, running a first session, confirming the policy held, and changing `policy.yaml` for her own agent. Each step says what to run, what a healthy result looks like, and what to do when the result is not healthy. Steps are done in order, from the quickstart's directory, each finished before the next begins.